# How to view managed Claude Security findings in a Claude Code session

The name Claude Security covers two separate offerings. The managed product, available on the Enterprise plan, is hosted scanning that monitors the repositories connected to it. The Claude Security plugin runs vulnerability scans inside Claude Code. When an organization uses the managed product, a developer with the plugin installed can read the hosted findings from a session.

1. **Confirm that your organization uses the managed product.** The command in step 5 displays that product's findings, so it applies only in that case.

2. **Read the requirements and the risks.** The plugin publishes both in the `anthropics/claude-plugins-official` GitHub repository, each under the heading "Findings from hosted Claude Security". Do this before you use the command.

3. **Check the plugin's Python prerequisite.** It needs version 3.9 or later as `python3` on your `PATH`:

   ```bash
   python3 --version
   ```

4. **Clear any warning in the `/claude-security` menu.** With no `python3` to be found, the menu opens with a warning that Claude Security won't work until one is installed, and installing Python 3 is the remedy. With an older `python3` first on your `PATH`, the warning reports the version it found, and the remedy is to place a newer `python3` first. Either change must be followed by starting a new Claude Code session.

5. **Show the findings.** Enter this in the session:

   ```
   /claude-security:hosted
   ```